**`context_window.used_percentage`, `remaining_percentage` and `context_window_size`**

`context_window.used_percentage` is a pre-calculated percentage of context used, supplied in the JSON that Claude Code sends on stdin to a status line script. `context_window.remaining_percentage` equals `100` minus `used_percentage`. `context_window.context_window_size` is the maximum context window size in tokens. In the example below, 8 percent is used and 92 percent remains.

```json
{
  "context_window": {
    "context_window_size": 200000,
    "used_percentage": 8,
    "remaining_percentage": 92
  }
}
```